**Four mistaken claims about Claude Enterprise MCP tunnel releases, corrected**

**"Release 3.0.0 means every component is at version 3.0.0."**
Only the Helm chart was. A release of the tunnel stack (the chart, the proxy image and the tunnel client image) takes its name from the chart version, while the images are numbered separately. In the December 15, 2026 release called 3.0.0, the proxy image `tunnel-gateway` was `v1.0.0` and the tunnel client image `tunnel-client` was `v0.4.9`.

**"Anthropic's support applies to the chart alone."**
Support extends to the images too. It begins at Helm chart 3.0.0, includes later charts, and covers the images that belong to those releases. Version 3.0.0 is a minimum that can move upward, and Anthropic gives notice ahead of any increase.

**"The images only run on amd64 machines."**
Both images in release 3.0.0 were built for two platforms, `linux/amd64` and `linux/arm64`. A team with Arm-based Linux machines had a matching build of `tunnel-gateway` and of `tunnel-client`.

**"The CA's algorithm is unspecified."**
A certificate authority (CA) issues certificates, and the stack's setup component can create one. For release 3.0.0 the algorithm was stated: a CA created by the setup component used ECDSA P-384. The statement is limited to CAs that setup itself created.

When quoting any of these values in a ticket or runbook, attach the release number. The image versions, the platform list and the CA algorithm above were all published for 3.0.0 specifically.